Two orange tones sit side by side in Hannah's fundraising deck for a community garden, and she cannot decide which should lead. She is working with Sunset Boulevard, a theme from the theme-factory skill in Anthropic's anthropics/skills GitHub repository, and the theme assigns a role to each one. Burnt Orange, `#e76f51`, is the primary accent color. Coral, `#f4a261`, is the secondary warm accent. An accent is a color used to draw the eye to particular elements, so the ranking answers her question: Burnt Orange leads and Coral supports it. On her slide comparing the donation goal with last season's total, Hannah chooses `#e76f51` for the goal, which matters most, and `#f4a261` for the earlier figure.